**Q: Does the productivity plugin's `/start` just guess what my acronyms and nicknames mean? I figured it decodes them silently.**

A: No, the decoding is interactive. During the first-run memory bootstrap, the `start` skill in Anthropic's productivity plugin has Claude analyze each task for names that might be nicknames, acronyms or abbreviations, project references or codenames, and internal terms or jargon. Claude is then told to ask you about them, as in the skill's example:

```
Task: "Send PSR to Todd re: Phoenix blockers"

I see some terms I want to make sure I understand:

1. **PSR** - What does this stand for?
2. **Todd** - Who is Todd? (full name, role)
3. **Phoenix** - Is this a project codename? What's it about?
```

The skill has Claude continue through each task, asking only about terms it hasn't already decoded.